To keep things tidy I'd like to put several similar tokens into one inventory rule in Tres Finance. That's fine, isn't it?

Not by default. The tres-erp-rule-suggestions skill in the TRES Finance plugin for Claude Code marks this as critical: each inventory rule, which sets `inventory_account`, should target exactly one asset class, because multiple asset classes in a single inventory rule will break reconciliation. The skill combines asset classes in one rule only if the client explicitly requests it with a clear reason. For related assets whose volume is too low to warrant their own rule, it lets them fall through to the default catch-all rule.